**I have no gateway, yet Claude Code says `diagnostics` is an extra input that's not permitted. I assumed this error was only a gateway thing.**

Before Claude Code v2.1.302, `Extra inputs are not permitted` could name `diagnostics` without any gateway. It happened when a session that had already used the Anthropic API switched to Amazon Bedrock or Google Cloud's Agent Platform without being restarted. A typical trigger is running `/setup-bedrock` in another Claude Code window, which moves a session you left open over to Bedrock.

On those earlier versions, run `/clear` in the affected session or restart that session.